A monitoring job that reads a Claude API telemetry destination's latest delivery error needs one more path segment after it leaves the beta. While it sent `anthropic-beta: telemetry-destinations-2026-08-11`, it found `last_error`, `last_success_at` and `last_error_at` one level below `delivery_health`. Requests without that header return the three fields a level deeper, for example:

```
delivery_health.traces.last_success_at
```

The new parent for all three is `delivery_health.traces`.